A district technology coordinator is recording who owns each piece of open material her team reviews, and on what terms it is offered. One entry is `k12-check-for-understanding`, the skill in Anthropic's GitHub repository anthropics/k12-teacher-skills that builds short formative math checks.

The answer sits in the `license` field at the top of the skill's SKILL.md file:

```yaml
license: "Copyright 2026 Anthropic, PBC · Copyright 2026 Learning Commons · SPDX-License-Identifier: Apache-2.0. Complete terms in LICENSE and NOTICE."
```

The skill is licensed under Apache-2.0. Two parties hold copyright, both dated 2026: Anthropic, PBC and Learning Commons. The line itself is only a summary, and it points to two files for the complete terms, LICENSE and NOTICE. The coordinator's record should list both copyright holders, and those two files are where she can read the full terms.